**Need a full curl command to archive a Bedrock Managed Agents agent. What JSON goes in the body?**

None. Anthropic's example archives a Claude Managed Agents agent on Amazon Bedrock with a bare POST, because the agent is identified in the URL:

```bash
curl https://bedrock.$AWS_REGION.amazonaws.com/anthropic/v1/agents/$AGENT_ID/archive \
    -X POST \
    -H 'anthropic-version: 2026-10-21' \
    -H 'anthropic-beta: managed-agents-2026-04-01' \
    --aws-sigv4 "aws:amz:$AWS_REGION:bedrock" \
    --user "$AWS_ACCESS_KEY_ID:$AWS_SECRET_ACCESS_KEY" \
    -H "x-amz-security-token: $AWS_SESSION_TOKEN"
```

Before running it, set five shell variables: `AWS_REGION`, `AGENT_ID`, `AWS_ACCESS_KEY_ID`, `AWS_SECRET_ACCESS_KEY` and `AWS_SESSION_TOKEN`. The `-X POST` flag sets the method, and the last three lines handle AWS Signature Version 4 authentication. This Archive Agent endpoint is in the beta part of the Claude API.